# How to deploy an organization plugin to Claude Desktop on Linux

This procedure applies to Claude Desktop on 3P, version 18.35363.0 or later on Linux, which loads organization plugins from `/etc/claude-desktop/org-plugins/`.

1. **Create the folders.** In a terminal, run:

   ```bash
   sudo install -d -m 755 /etc/claude-desktop /etc/claude-desktop/org-plugins
   ```

2. **Prepare the plugin folder.** One subdirectory holds one plugin, and the subdirectory's name becomes the plugin's canonical name. A folder called `code-reviewer` is the plugin `code-reviewer`. It can carry the manifest at `.claude-plugin/plugin.json`, a `version.json` whose version triggers updates, an `.mcp.json` that lists MCP servers, and the folders `agents/`, `commands/`, `skills/`, and `hooks/`.

3. **Copy the folder** into `org-plugins/` on each device with your MDM (mobile device management) or software-distribution tool.

4. **Set ownership and modes.** `root` should own `/etc/claude-desktop`, the `org-plugins` directory, and every item inside. Group and others get read access without write access. Folders take mode `755`, as do the programs and scripts that a plugin runs. All other files take `644`.

5. **Check for symlinks.** Claude Desktop follows a plugin folder that is a symlink, so give the target, its contents, and the folders holding it the same protection. Symlinks inside a plugin that point outside that plugin are skipped.

6. **Relaunch Claude Desktop.** The plugin shows up on the **Plugins** page, where users install it, unless you have set it to install automatically.

When the plugin doesn't appear, or one of the servers in its `.mcp.json` is absent, open the Claude Desktop diagnostic report and read the **MCP servers** section for the reason.